**Anthropic's guide to developing test cases as an evaluation step**

Anthropic's guide to developing test cases is one of two things involved in preparing an evaluation of Claude. According to a reference answer in the Claude Cookbook's Retrieval Augmented Generation (RAG) guide, published July 2, 2024, one step is to develop your test cases and the second is to review that guide. A generated answer that named "build a strong input prompt" as the other step was marked incorrect by the Claude 3.5 Sonnet judge.